# Reference card: chart values that describe the cluster and its storage

Self-hosted Claude Managed Agents installs on Kubernetes from two Helm charts. The sandbox chart reads `cma-values.yaml`, where these keys adapt it to a cluster other than Google Kubernetes Engine (GKE) and control cleanup.

| Key | Accepts | Notes |
| --- | --- | --- |
| `platform` | `eks`, `aks`, `generic` | Amazon EKS, Azure Kubernetes Service (AKS), or any other cluster |
| `runtimeClass.name` | A RuntimeClass name | For `generic`: the class for gVisor or another sandboxed runtime |
| `aks.networkPolicy` | `cilium`, `calico`, `azure` | The AKS cluster's network policy engine |
| `dispatcher.retentionDays` | A number of days | The default, `0`, leaves retention cleanup off |

All three `platform` values assume the upstream Agent Sandbox controller with its extensions and a network plugin that enforces NetworkPolicy.

The AKS engine limits `egress.mode`, the setting for what sandboxes can reach. With `calico` or `azure`, keep `publicInternet`. The `closed` and `gateway` modes require `cilium`, LocalDNS (the AKS per-node DNS proxy) switched off, and further setup described in the documentation inside the release archive.

`dispatcher.retentionDays` covers sessions that nobody archives. The dispatcher, which gives each session its sandbox pod, may delete a session's `/workspace` volume after the sandbox has been stopped that many days. Stopped days from before the change count too, so the first deletions can come about 5 minutes after the value is applied. Pick a number above the longest time a session waits for a message plus the longest outage. A session that loses its volume gets an empty `/workspace` next time, except for fresh clones of its repositories.

Complete values files, one per kind of cluster, ship in `kubernetes/chart/examples/`. Read the Amazon EKS one before copying it, since it removes a session's files after 7 idle days.